A 400 after trying to change a Claude Enterprise member's role can come from an administrative role or from the identity provider. Promoting someone to `owner`, `membership_admin`, or `primary_owner` fails, and so does modifying a person who already has one of those three roles, since claude.ai organization settings is where they are handled. Organizations whose identity provider controls roles through advanced SSO or advanced SCIM provisioning get the same status on role updates. These limits apply to the Admin API endpoint `POST /v1/organizations/users/{user_id}`.